**Twenty results by default, one hundred at most**

A caller who sets no pagination values on the sample search tool in the mcp-builder Node/TypeScript guide asks for up to 20 results with none skipped. The page size can be any whole number from 1 to 100, and the number skipped can be any whole number from 0 upward. This guide, found in the anthropics/skills repository and covering v1 of `@modelcontextprotocol/sdk`, writes these rules with the validation library Zod as two fields named `limit` and `offset`.

```typescript
limit: z.number().int().min(1).max(100).default(20),
offset: z.number().int().min(0).default(0)
```